**Q: My hands are often busy and I'd love to just chat with Claude out loud, like a phone call. Do I have to sit through each whole answer before I can say anything?**

You don't. The feature you want is voice mode, a spoken conversation in which you talk and Claude talks back, with no need to touch the keyboard. If Claude starts heading somewhere you didn't intend, you can interrupt it mid-sentence. When a follow-up question occurs to you, you can ask it at that moment, as you would with a person. This is what separates voice mode from dictation, Claude's other speech feature, which only converts your words to text in the message box and gets a written reply.